A container for a freight-quote assistant mounts one token file and points two environment variables at it. The team's federation rule, which lets their operator service account call the Claude API, has no audience filled in.

For Linked billing (Claude Platform OAuth, beta), one token usually won't serve both purposes in that setup. A blank rule expects the audience `https://api.anthropic.com`, while the client assertion sent to `auth.claude.com` must have exactly one audience, the app's **Expected audience** from its **Client authentication** tab. These usually differ, so request a JWT for each audience from your identity provider and keep two files.

The SDK and CLI read the federation JWT from the file named by `ANTHROPIC_IDENTITY_TOKEN_FILE`. The client assertion goes in the file named by `CLIENT_ASSERTION_FILE`, which Python code reads like this:

```python
import os
from pathlib import Path

assertion_file = Path(os.environ["CLIENT_ASSERTION_FILE"])
```